**Must a risk detection fix go through Claude Code?**

*A coworker told me flagged agents can only be repaired with the generated prompt. I'd much rather make a small edit with my own hands. Self-hosted Claude Managed Agents.*

Your coworker has described one of two options. To make the change yourself, click **Open agent** and edit the agent directly, for example by turning off tools it has no need for. The alternative is under **Fix with Claude Code**, where a prompt is ready to send to Claude Code with **Open in**. Whichever you choose, existing sessions still carry their original tools afterward, so interrupt the running ones and then update or archive each session. An archive can't be undone and can lose files.